**Poll or block on the compaction future?**

*Python, Claude API, summary request running in a thread. When do I wait on it?*

Poll during the loop and block once after it. In background compaction (beta, `compact-2026-09-04`), check `pending.done()` at the start of every turn and swap before that turn's request goes out. After the last turn, `pending.result()` waits for a summary still on its way, so it isn't lost before you save or continue the conversation.

```python
def swap_in(history, summary, sent):
    if summary.stop_reason == "compaction":
        history[:sent] = [{"role": "assistant", "content": summary.content}]

# Top of each turn
if pending is not None and pending.done():
    swap_in(history, pending.result(), sent)
    pending = None

# After the loop
if pending is not None:
    swap_in(history, pending.result(), sent)
```

`pending` is the request's future, and `sent` is how many messages that request held.